**Q: One of our contractors is in our Claude Enterprise organization, belongs to another company's organization too, and has an individual plan. If I sign them out with the Admin API, is the effect contained to our organization?**

Mostly it isn't. With the beta endpoint `POST /v1/organizations/users/{user_id}/sign_out`, just one thing is limited to the organization that sends the request: the OAuth tokens, which apps such as Claude Code hold.

Sign-in sessions, trusted devices (those registered as trusted for sensitive actions), and push-notification registrations belong to the person's Claude account. Ending them therefore reaches every place that account is used, including the other company's organization and the individual plan. Your contractor will be signed out there as well.